**Q: We skipped Sonnet 5.5 and are jumping from Claude Sonnet 5 straight to Claude Sonnet 5.6. I was told the 5.5 list is close enough. True?**

No. Following it would miss two steps that Claude Sonnet 5 needs: replacing forced tool use and replaying stored conversations through the right account. For Messages API code coming from Claude Sonnet 5, these steps come on top of the shared ones:

1. Swap forced tool use for `auto` with strict tools, since forced tool use returns errors on Claude Sonnet 5.6.
2. Replace any advisor that the model rejects, and expect encrypted advice.
3. Cap batch requests at 128,000 output tokens.
4. Replay stored conversations through the same account that produced them.